**Evidence offered for Claude Opus 5.5 in research, finance, and chart reading**

When Anthropic recommended Claude Opus 5.5 for knowledge work on November 12, 2026, it cited its own internal tests along with customer statements. The results below are as reported by Anthropic and by one customer that it quoted.

The research test examined care with figures and sources. Opus 5.5 had to write reports on a company's quarterly performance from nothing but a saved snapshot of the web, and the company's earnings release was hard to locate in that snapshot. An automated grader compared every figure and quote with the saved pages. A single invented figure or quote was enough to fail a report. Of the 18 reports that Opus 5.5 wrote across effort settings (levels that govern how long the model thinks), 16 passed.

A second test covered financial analysis. Given a proposed merger between two fictional HR software companies, Opus 5.5 built a financial model in Excel and converted it into an executive presentation on whether the deal made sense at its price. Claude Opus 5 needed 93 minutes for the same task. Opus 5.5 needed 63, cost half as much, and delivered a more thorough model and an easier-to-read presentation.

On vision, Anthropic calls Opus 5.5 its best Opus model, accurate on dense documents, charts, screenshots, and diagrams. At its lowest effort setting it outperformed Opus 5 at its highest in reading values off dense charts.

The outside account came from Frank Corrao, who leads central equity quant research engineering at the investment firm Walleye Capital. He said that at higher effort settings Opus 5.5 spotted an off-by-one error in the minute indexing of the firm's own instructions and corrected for it, while noting that this would cost it points with the grader. In his words, "It was right, and no model we've tested had caught and acted on that before."